Claude and Claude Code are two AI products combined in one Team or Enterprise subscription, and each fits different work. Claude, available on the web, desktop and mobile apps, suits writing, research, analysis and collaboration across teams. Claude Code, a command line tool, suits terminal-based coding workflows and development tasks.